**Q: Which beta header do I need to give Claude example arguments for one of my tools? I remember reading I'd have to use the beta client.**

A: None. In the Claude API, `input_examples` is a plain field on a normal `tools` entry, so it needs neither a beta header nor the beta namespace.

The examples show Claude how to call the tool: when an optional parameter belongs in the call, which formats to use for values, and how nested inputs should be structured. For a `get_weather` tool, it can be as small as this:

```json
"input_examples": [{"location": "New York, NY"}]
```

The field works on user-defined tools and Anthropic-defined client tools, but not on server tools or the computer use and browser use toolsets. Examples also add to prompt tokens.